Three tools with "connector" in their names (`get_connectors`, `get_connector_authorization_url` and `get_connector_connect_info`) and two with "action" in theirs (`list_actions` and `execute_action`) belong to the Windsor.ai plugin for Claude. Its marketplace listing also shows `get_data`, `get_fields`, `get_options`, `get_custom_fields`, `create_custom_field` and `upload_files` in the same tool list, which has 19 entries in total.